**Making a federated connection win without dropping a broad domain entry**

Claude's requests to a federated connection's host arrive with no token, but the overriding entry is still needed for other hosts. In Claude Tag, the entry takes over when its scope is narrower or when it was added earlier at the same scope, so both conditions have to be undone. Apply the bundle containing the connection at a scope equal to or narrower than the entry's. Next, delete and re-create the entry with unchanged settings so the connection predates it. The procedure lets you retain a wide allowed domain entry such as `*`.